# One service principal, many organizations: why `aws:SourceArn` matters

When a customer-managed encryption key (CMEK) is used on Claude Platform on AWS, its AWS KMS key policy gives access to the service principal `aws-external-anthropic.amazonaws.com`. That name should come only from Anthropic's published documentation, never from an email or chat message.

The principal is not unique to you. All organizations on Claude Platform on AWS share it, so the policy needs a condition that narrows its access to workspaces in your organization's AWS account. `aws:SourceArn` does that job.

Anthropic's sample policy (`"Version": "2012-10-17"`) holds three Allow statements:

1. `AccountRootAdmin`: `kms:*` for `arn:aws:iam::<AWS_ACCOUNT_ID>:root`.
2. `AllowClaudePlatformOnAWSCrypto`: `kms:Encrypt`, `kms:Decrypt`, and `kms:GenerateDataKey` for the service principal.
3. `AllowClaudePlatformOnAWSDescribe`: `kms:DescribeKey` for the service principal.

`<AWS_ACCOUNT_ID>` stands for the account that hosts the organization. The second and third statements both keep `aws:SourceArn`. Here is the third in full:

```json
{
  "Sid": "AllowClaudePlatformOnAWSDescribe",
  "Effect": "Allow",
  "Principal": {
    "Service": "aws-external-anthropic.amazonaws.com"
  },
  "Action": "kms:DescribeKey",
  "Resource": "*",
  "Condition": {
    "ArnLike": {
      "aws:SourceArn": "arn:aws:aws-external-anthropic:*:<AWS_ACCOUNT_ID>:workspace/*"
    }
  }
}
```

The crypto statement has the same `ArnLike` entry and adds `"StringEquals": {"kms:EncryptionContext:anthropic:compartment_uuid": ["<COMPARTMENT_UUID>"]}`, where the placeholder is the workspace's compartment ID.

Two other restrictions stay out of the policy. `aws:SourceAccount` is omitted because the calls Anthropic makes to the key carry the source ARN only. IP-based restrictions are not to be used either.